Budget approval for a paid replay is due tomorrow, and the developer of a chemistry lab-notebook assistant on Claude Mythos 5.1 does not yet know whether his recordings contain enough reasoning to make the run worthwhile.

The replay tests preserved thinking, the Claude API check that invalidates `thinking` blocks once something earlier in the conversation has been edited. It is only informative when captured requests send such blocks back. Before replaying, he should count the `thinking` blocks in the captured assistant turns, which the probe script's dry run does for him:

```text
python3 shared/preserved-thinking-migration/drop_block_probe.py captures/ --dry-run
```

`--dry-run` validates the capture, prints the plan, including the number of thinking blocks it will replay, and sends nothing. A count of zero means a real run would score perfectly and prove nothing, so he would need new captures before spending money.